Diego handles infrastructure for a company that uses AWS, Azure and Google Cloud. He wants to know whether command-line tools running in a Claude Code cloud session can reach those providers' endpoints.

With **Limited** network access and **Allow package managers** checked, which is the state of a new cloud environment, the default allowlist includes many of them. Google Cloud entries include cloud.google.com and `*.googleapis.com`. For Microsoft and Azure there are azure.com, dev.azure.com, `*.microsoftonline.com` and packages.microsoft.com, among others. AWS is covered by `*.amazonaws.com` and `*.api.aws`. Oracle and Java hosts such as oracle.com and java.com appear too, along with `*.r2.cloudflarestorage.com`.

Diego should match each hostname his tools call against these entries. If the unified HIPAA configuration is applied to his organization, its network rules are what he needs to consult.